**What Zencoder Needed and What It Got: A Comparison**

Zencoder, a maker of AI agents for software engineering, set out to build an enterprise coding platform with several requirements. Anthropic's case study on the company pairs those requirements with what the Claude Code SDK and related offerings made possible.

| Area | The need | The reported outcome |
|---|---|---|
| Deployment | Many customers were forced to rely on complex and costly traditional VPC setups. | Zencoder offers zero-VPC deployment for enterprises with strict security standards and instant self-serve adoption for entry-level users. |
| Model capability | Sophisticated enterprise code that simpler models couldn't handle called for cost-efficient access to elite LLMs. | Zencoder obtained cost-efficient access to Opus 4.1, described as essential for huge, multi-repository codebases. |
| Billing | Customers had no way to estimate budget and ran out of AI capacity by mid-month. | Opus 4.1 access and Max plan subscriptions allowed predictable billing with higher token limits and daily resets. |

Zero VPC Architecture is Zencoder's name for a local CLI-based solution that enterprise customers can deploy within their own security perimeters. Alongside it, the platform required fast, deep multi-repository indexing to cope with million-line codebases and complex microservices architectures. Of all the requirements, predictable billing was the one Zencoder wanted most.

On the engineering side, the case study says integration was straightforward because the SDK follows industry-standard patterns, particularly support for MCP, a standard that Zencoder had already adopted. The SDK's "clean, well-documented APIs" let the team skip integration challenges and go right to building features.